**Who owns voice in a single agent loop**

Once subagents are folded into one agent loop as skills and tools, voice is the main prompt's responsibility. A subagent prompt that sets its own persona or tone therefore contains something the fold has to deal with, and it is recorded ahead of time. Spotting those persona and tone instructions is one of the jobs Claude does while reading prompts in Step 0 (Audit) of Anthropic's single-agent-loop-kit skill. The same step says that having its own persona does not earn a subagent a separate context: "One agent should have one voice."